**Fetching metadata for a known set of files on the Claude API**

An application that already holds specific file IDs can retrieve their metadata in one request instead of paging through a full listing. The Claude API's List Files endpoint (`GET /v1/files`) accepts up to 100 distinct IDs, with duplicates removed before counting, and answers with one page whose `next_page` field is null. The query parameter for this is `ids[]`. A request that uses it cannot also carry `limit` (page size) or `page` (cursor). IDs of deleted or otherwise non-visible files are dropped from the results without notice.